**The Claude Agent SDK and Claude Code sit on opposite sides of the credit boundary**

Subscribers to Claude Max, Ultra, and Team receive monthly credits for the Claude API. After a Claude Console organization is linked to the plan, the credits land there every billing cycle (monthly for annual plans). Their purpose is to let subscribers build and run applications and agents of their own, and the list of covered products follows that purpose.

Four products are covered:

- the Claude API
- Claude Managed Agents
- the Claude Agent SDK
- the playground in the Claude Console

Using the credits on these products doesn't require adding a payment method to Claude Platform.

Claude Code is not on the list. Consider a developer who writes an agent with the Claude Agent SDK and uses Claude Code as a coding tool along the way. The agent's usage in the linked organization draws on the included credits, and the Claude Code sessions do not. Extra usage in the Claude apps is excluded as well. The credits also leave the subscription itself alone: usage limits in Claude and in Claude Code are the same after claiming as before.

A second boundary concerns where requests are sent. The credits can be used only on the Claude Platform, and no cloud platform is covered. This remains true for a developer who uses the Claude Console with a cloud platform, because working through the Console doesn't make the credits available there.